**Q: What files does `/tabular-review` in the corporate-legal plugin produce?**

Step 5 of the skill (anthropics/claude-for-legal repository) writes the review table in three formats. Markdown is always produced, for reviewing the table in the session. CSV is always produced too, as a pair: one file holds the values, and a companion `_sources.csv` holds the quotes and their locations. Splitting them keeps the main file clean while leaving the evidence trail complete. The third format is a spreadsheet, either Excel (`.xlsx`) or Google Sheets, depending on which one the user works in. Claude is instructed to ask about that choice rather than guess.